# How to grant triage and reviewer access to an Amazon S3 Case bucket

With Enterprise Frontier Safeguards (beta), Anthropic writes Safety Cases, which are requests to investigate a set of messages, into your Case bucket. Anthropic recommends granting access prefix by prefix, so that the people who triage alerts never see prompts and responses. These steps apply to Amazon S3.

**1. Decide which prefixes each role reads.** Triage staff need `review-cases/`, with one file per case, and `review-notices/`, which holds Anthropic's Safety Notices about those cases. Reviewers need both of those plus `transcripts/flagged/`, where a Transcript (a readable copy) of each message in a case is stored.

**2. Grant the three read permissions.** Every reader needs:

- `s3:GetObject` on the prefix
- `s3:ListBucket` on the bucket
- `kms:Decrypt` on the bucket's key

**3. Narrow the listing permission.** Because `s3:ListBucket` is granted on the bucket, add an `s3:prefix` condition that confines it to the intended prefix. Outside `transcripts/flagged/`, the `transcripts/` prefix can contain requests that never lead to a Safety Case.

**4. Let reviewers write.** Responses go to `review-responses/`, one file per case. Writing there takes two further permissions: `s3:PutObject` on `review-responses/*` and `kms:GenerateDataKey` on the key. Triage staff have no responses to write and don't need them.

**5. Tell reviewers how long files last.** Read access to a Transcript helps only while the file exists, and Transcripts expire after up to 30 days. A reviewer who expects to need one later has to copy it to other storage. Cases, notices and responses last much longer, 2,555 days (about 7 years) by default.